**Is `flush=True` failing, or does the thinking summary really not trickle in?**

*Streaming Claude Sonnet 5.6 in Python with summarized thinking. The answer prints bit by bit, yet the summary sits silent and then lands afterwards. I've been hunting for a buffering bug for an hour.*

Your print call is probably fine, because this timing is how the model delivers summaries. On Claude Sonnet 5.6 and Claude Opus 5.6, a thinking summary requested through `thinking={"type": "adaptive", "display": "summarized"}` arrives only when its thinking block finishes, not while the block is in progress.

To show activity during the wait, react to the start of the block in your Anthropic Python SDK event loop:

```python
for event in stream:
    if event.type == "content_block_start" and event.content_block.type == "thinking":
        print("\n[Thinking...]")
    elif event.type == "content_block_delta" and event.delta.type == "thinking_delta":
        print(event.delta.thinking, end="", flush=True)
```

Here `stream` comes from `client.messages.stream(...)`.